Blocking any browser action that strays from what the user originally asked for is the job of a classifier that runs before Claude acts, for instance before it opens a new website or types into a page. Actions determined to be safe go ahead without a manual approval, though a setting lets users turn this off and approve steps themselves. Anthropic uses the mechanism behind Claude Code's auto mode for this, and it is how Claude in Chrome approves actions automatically.